**Q: `inference_hooks_enabled` is true, so our prompts are being inspected already?**

That value alone can't tell you. In the Compliance API's effective organization settings, returned by `GET /v1/compliance/organizations/{organization_id}/settings`, `inference_hooks_enabled` reports only whether Inference hooks are allowed for the organization. It mirrors the admin setting "Allow for your organization", under "Inference hooks".

Being allowed and being in use are separate questions. To see whether prompts are actually inspected, check `inference_hooks_configuration`. A script that summarizes the organization's state should read both, using the Boolean for permission and the configuration setting for whether inspection happens.